A data-cleanup service charges a flat fee per job, so its developer wrote a timer that kills long runs to keep costs down. Claude Managed Agents (beta, header `managed-agents-2026-04-01`) offers a direct control: the optional `budget` field of CreateSession, a hard dollar cap on the session's list-priced spend.

```json
{
  "agent": "agent_abc123",
  "environment_id": "env_abc123",
  "budget": {
    "type": "limit",
    "max_list_cost": { "amount": "2500", "currency": "USD" }
  }
}
```

The `amount` is an integer written as a string and counted in cents. So `"2500"` means $25.00, `"500"` means $5, and a developer who sends `"25"` has set a cap of 25 cents. `USD` is the only currency. The budget has to be set when the session is created: a session update can change or remove it later but can never add one.